Yuki supports a data engineering group and keeps track of where its Claude Code plugins come from. She discovers that some plugins never passed through a repository on her list. They load from folders on the developers' machines and inside projects, and she wants to stop that.

These are `@skills-dir` plugins, which Claude Code loads from `~/.claude/skills/` or from a project's `.claude/skills/` directory. The setting that blocks them is `blockedMarketplaces`, the organization's blocklist of plugin marketplace sources, using a dedicated entry that needs no repository name. In `managed-settings.json` she writes:

```json
{
  "blockedMarketplaces": [
    { "source": "skills-dir" }
  ]
}
```

The key is managed-only, so it has to go in the settings her organization deploys. It is unset by default, meaning nothing is blocked until she adds entries.